**What IAM actions reach inside the Claude Console on Claude Platform on AWS**

IAM actions for Claude Platform on AWS control access to Claude Console data only when a page reads and writes that data through the AWS gateway. Claude Platform on AWS is Anthropic's platform accessed through an AWS account. Routing can vary within one page, so some parts may use the gateway while others don't. Any page or page element that avoids the gateway sends its requests directly to Anthropic, and no IAM action check is run on them.